An engineer writes a helper for the Anthropic Python SDK that can only work asynchronously and that reads files from disk. She has two questions: whether the blocking client needs a matching method, and which concurrency library to call.

The anthropic-sdk-python CLAUDE.md answers both. A helper that only works async goes on the `Async*` resource only, as `AsyncWork.worker` does. She should not add a sync method that casts the client.

For the library, async helpers use `anyio`, so that they work under any event loop the client supports. That includes `anyio.Path` and `anyio.to_thread.run_sync`. Calling `asyncio` directly is ruled out, and so is blocking on `pathlib` I/O. For her file reads she uses `anyio.Path` in place of `pathlib`.